**Where the token in the EFS link request comes from**

Anthropic's beta endpoint `/v1/user_profiles/{profile_id}/providers/aws/bedrock_workspaces` expects an `application_token` in its body, and AWS issues that value. A platform linking an end customer's Amazon Bedrock project to their Enterprise Frontier Safeguards (EFS) user profile requests a fresh token for the project and has roughly an hour to send it on. The token arrives as `applicationToken` in the response to `start-trusted-access-program-project-application`, called with the program `anthropic-efs`:

```bash
aws bedrock start-trusted-access-program-project-application \
  --program-identifier anthropic-efs \
  --project-identifier "$PROJECT_ID" --region us-east-1
```